Editor autocomplete goes blank whenever the developer of a houseplant-care app touches Claude's answer in TypeScript. He wants field names suggested without adding Zod to the project.

The helper `jsonSchemaOutputFormat()` passes a plain JSON schema to `client.messages.parse()` for Claude structured outputs, which make the response follow that schema. It takes the schema object itself. Written inline with `as const`, the schema gives `parsed_output` its type, unioned with `null`:

```typescript
import { jsonSchemaOutputFormat } from "@anthropic-ai/sdk/helpers/json-schema";

const client = new Anthropic();
const response = await client.messages.parse({
  model: "claude-opus-5-6",
  max_tokens: 1024,
  messages: [{ role: "user", content: "Extract: my fern looks dry." }],
  output_config: {
    format: jsonSchemaOutputFormat({
      type: "object",
      properties: { plant: { type: "string" }, needs_water: { type: "boolean" } },
      required: ["plant", "needs_water"],
      additionalProperties: false
    } as const)
  }
});
// parsed_output: { plant: string; needs_water: boolean } | null
```

An imported or generated schema yields `unknown` instead. The helper doesn't validate the response, so violations of constraints the API doesn't support, such as `minimum`, go uncaught.